An administrator set old coding sessions to expire after 45 days. Local ones vanish on time, but sessions that engineers run on a remote build server or in WSL linger in the app.

Automatic deletion in Claude Desktop on third-party (3P) leaves Code sessions on an SSH host or in WSL alone by default. To include them, set `codeSessionRetentionIncludeSshAndWsl` to `true` in the same source as `codeSessionRetentionDays`. The key requires Claude Desktop 18.19841.0 or later. Update each device first, because a version that doesn't recognize the key can turn off other settings. Users get no warning, and the app can't restore a deleted session.

The key removes the session and the app's copy of its conversation on the user's device. Every file on the SSH host or inside the WSL distribution stays, including worktrees and Claude Code's own transcripts.